**Adding and removing users in an RBAC group**

Membership of a role-based access control (RBAC) group supports three operations in the Anthropic Rust SDK: adding, listing and removing. Retrieving or updating one member, which `client.organization().workspaces().members()` allows for workspaces, has no counterpart here. A `POST` to `/v1/organizations/rbac_groups/{rbac_group_id}/members` gives `RbacGroupMember`, a `GET` on that path gives `Page<RbacGroupMember>`, and a `DELETE` with `/{user_id}` appended gives `DeletedRbacGroupMember`. These are `add(MemberAddParams)`, `list(MemberListParams)` and `remove(MemberRemoveParams)` on `client.organization().rbac_groups().members()`.

```rust
// params: MemberRemoveParams -> DeletedRbacGroupMember
client.organization().rbac_groups().members().remove(params).await;
```